An astronomy club's volunteer developer wants help processing telescope logs. One pass takes an hour or more of downloading, scripting and checking, and members come back later with follow-up requests that build on the files already produced. His home-made script loses its working directory and its conversation every time it exits.

This workload matches two of the cases Claude Managed Agents is best for. The first is long-running execution: tasks that run for minutes or hours with multiple tool calls. The second is stateful sessions, which keep persistent filesystems and conversation history across multiple interactions. A session is a running agent instance within an environment, and follow-up requests are sent to it as further user events.

The product is in beta. Because of this statefulness it is not eligible for Zero Data Retention, except for self-hosted Managed Agents under Legacy ZDR.